**Q: We rotate refresh tokens and revoke the old one instantly. Any trouble with Claude Desktop?**

Yes, it can cost users their sign-in. Claude Desktop refreshes a managed MCP server's OAuth tokens in the background before they expire. When the authorization server has no grace period, a refresh request that gets no reply in time can end the user's sign-in.

If your authorization server rotates refresh tokens, meaning it replaces the refresh token with a new one, configure it to keep accepting the previous refresh token for a while. That grace period should be at least 30 seconds.